A project manager wants Claude to update figures in Excel, refresh a PowerPoint deck, and revise a Word report. He assumes that separate programs cannot slow each other down, yet his laptop struggles with all three busy.

His assumption is only half right. Other Office apps run in their own processes, separate from Excel's, but they share the same CPU and memory on the computer. Office starts to monitor add-in memory once the device passes 80% memory use.

When Claude for M365 works across Office apps, he should ask it to finish in one app before it moves to the next: complete the Excel update first, then the slides, then the report. Closing files that he is not working in also helps.